To learn what happened to a dashboard, a reader looks at the end of the run output, where one of three outcomes appears. A new dashboard is reported as *Created* along with its URL, an existing one as *Updated* along with its URL, and a run that could not publish prints the fallback sentence instead. Runs on the Quality Register add a sensitivity line underneath. The Claude for Manufacturing plugin sets this reporting format in the "Report it" step of its live-dashboard rules.